Someone browsing the Claude marketplace on claude.com for a way to book tours and activities will find a plugin whose tagline reads exactly "Book Tours & Activities". That plugin is GetYourGuide. It can be added to Claude, and its marketplace page offers a link labeled "Add to Claude" for doing so.